**Q: There seem to be two different certificate complaints for mail on self-hosted Claude Managed Agents. How do I tell them apart?**

One is about the name and the other is about the signer.

- `the certificate is not valid for the configured host`: your `mail.host` value isn't a name on the mail server's certificate. Set `mail.host` to a name that the certificate carries.
- `the certificate is signed by an authority this host does not trust`: the signer is the issue. Use a certificate from an authority that your server trusts, or set the server up to trust your own certificate authority.

Both messages appear in the server log and in the output of the `check-mail` command. Restart the server once the fix is in.